Running `ant auth print-credentials --access-token` with its output redirected refreshes the token that the Anthropic Ruby SDK uses after an `ant auth login` sign-in:

```bash
ant auth print-credentials --access-token > /dev/null
```

Renewal happens if the token has expired or expires within 2 minutes, and the new token is saved. Redirecting to `/dev/null` keeps the token out of your terminal and logs. The SDK reads the new token on its next Claude API request, so the application keeps running. A warning that the token couldn't be renewed means you should sign in again with `ant auth login`.